**Q: We build consumer devices with GPL v3 object code inside. When do we owe Installation Information, and is there an exception?**

Section 6 of the GNU GPL v3.0 (reproduced in THIRD_PARTY_NOTICES.md of anthropics/skills for FFmpeg 7.0.2) requires it when object code is conveyed in, with or specifically for use in a User Product, such as a consumer product, as part of a transaction transferring the right of possession and use in perpetuity or for a fixed term, however the transaction is characterized. The Corresponding Source must then come with Installation Information, the methods, keys and other information needed to install and run modified versions. The requirement does not apply if neither you nor any third party retains the ability to install modified object code on the product, for example when the work is installed in ROM.